Melissa Dunham, Senior Director of Information Technology at Jamf, cited a policy change as an example of how Claude compressed routine drafting at the company. "When Jamf changed its hardware refresh cycle policy, the full communications package was drafted, reviewed, and finalized in about four hours," she said in Anthropic's case study. "Previously, that scope would have required two to three business days." She added that the quality of the output was high enough for the review cycle to fall from three rounds to one.